**Estimating work for a Claude ticket routing rollout. Is "wrap the script in a service" a task under both designs or just one?**

Put it in both estimates. A Claude-based routing script needs to be wrapped in a service whichever integration you choose. In the push-based design, the support ticket system sends a webhook event to your routing service, which classifies the intent and routes the ticket. In the pull-based design, your code pulls the latest tickets on a given schedule and routes them at pull time, and this version needs the service wrapper too. The estimates differ elsewhere: push adds the requirement of a public endpoint, while pull is easier to implement overall but needs a sensible pull frequency.